**IT says BigQuery is now set up for our Claude Desktop. What do I do on my end, and will I have to keep logging in to Google every day?**

On a third-party inference deployment of Claude Desktop, each user connects individually. Open **Plugins** in the app, look under **From your organization**, and click **Add** beside **BigQuery**. Google's consent screen then appears in your browser, and you approve it there.

You shouldn't need repeat logins just to keep the token fresh. Claude Desktop automatically asks Google for offline access, so your token refreshes in the background and you aren't sent through another sign-in. You don't have to request offline access yourself.